**I've always put `defer` on script tags and assumed it was harmless. So it can't be why my Zoom Virtual Agent script loads only some of the time, can it?**

It can. The Virtual Agent troubleshooting guide in the Zoom plugin for Claude, found in Anthropic's knowledge-work-plugins repository, names the `defer` attribute as a cause of script tags that load inconsistently. According to the guide, `defer` can break execution order in certain third-party-link flows. The claim is limited to those flows and does not say that `defer` always fails.

The recommended fix is to remove `defer` or to use `async` instead. The guide doesn't declare either option the default, and it says the choice should be based on the page lifecycle.